The network allowlist of the standalone Claude Science desktop app can be managed by each member individually or placed under the organization's management, and an organization setting decides which. When that setting changes, the Claude Compliance API logs the before and after states as boolean or null values. The change is visible through `GET /v1/compliance/activities` in a `ClaudeOrganizationSettingsUpdated` activity, as the `updates` entry typed `claude_science_managed_network_allowlist_enabled`.